**Q: My MCP server called "my server" works fine in Claude Desktop. Why won't Claude Code import it?**

The space in the name is the likely cause. Claude Desktop accepts characters such as spaces and periods in server names, but Claude Code's `claude mcp` commands allow only letters, numbers, hyphens, and underscores. That name check is the most common reason `claude mcp add-from-claude-desktop` can't import a server.

Read the text after the server name in the `Could not import` line to confirm. A name problem shows `Invalid name`. The reason can also be something else, such as a server configuration that fails validation, or a server that your organization's MCP policy blocks.